**Someone on my team said "just use ant." I only know the SDKs, so what is ant, and why would I bother?**

`ant` is Anthropic's command-line client for the Claude API, launched on April 8, 2026. The launch named three benefits. The `ant` CLI made interacting with the Claude API faster. It integrated natively with Claude Code. It also let you version API resources in YAML files, so that a resource's definition could live in a text file with a history of changes. If your teammate works in Claude Code or wants resource definitions tracked as files, the second or third point is probably the reason for the suggestion. Anthropic's CLI quickstart covers getting started.